**Timeline: one matter from opening to archive**

This sequence follows a matter with the slug `vendor-xyz-nda` through the matter-workspace skill of the commercial-legal plugin (GitHub repository anthropics/claude-for-legal). A slug is the lowercase, hyphenated name of a matter's folder.

**Opening.** After intake, the matter's `history.md` is seeded. The file is an append-only event log with the most recent entry at the top, and its first entry follows this shape:

```markdown
## [YYYY-MM-DD] — Matter opened

Intake completed. Slug: `[slug]`. Status: active.
```

The entry also holds any initial context worth preserving beyond matter.md, the file that describes the matter.

**Activation.** The user runs `/commercial-legal:matter-workspace switch vendor-xyz-nda`. Once the skill has confirmed that `matters/vendor-xyz-nda/matter.md` exists, it rewrites the relevant line of the practice-level CLAUDE.md as `Active matter: vendor-xyz-nda` and displays the matter.md summary so that the user can check it is the right matter. Had the file been missing, the skill would have offered the `new` subcommand for that slug.

**While open.** `/commercial-legal:matter-workspace list` goes through `matters/*/matter.md` and reads each status from the front-matter or first few lines. Its table has the columns Slug, Client, Matter type, Status, Opened and Active, and `vendor-xyz-nda` carries the `*` that marks the active matter.

**Closing.** `/commercial-legal:matter-workspace close vendor-xyz-nda` checks that the folder exists, appends a "Closed" entry with today's date to `history.md`, and moves `matters/vendor-xyz-nda/` to `matters/_archived/vendor-xyz-nda/`. Because this was the active matter, `Active matter:` becomes `none — practice-level context only`.

**Afterwards.** The matter still shows up in `list`, now under the separate "Archived" heading that covers `_archived/*`.